# Configuration review: a Code-only MDM profile with Code Mode

An administrator proposes an MDM profile for Claude Desktop on third-party (3P), connected directly to Amazon Bedrock. Developers should see only Code, the embedded Claude Code interface, and be able to turn on Code Mode, the experimental feature in which Claude writes scripts that call its tools. Sessions use the sandbox.

| Key | Proposed value |
|---|---|
| `desktopHome` | `off` |
| `codeModeWithSandboxEnabled` | `true` |
| `allowedEgressHosts` | two internal hosts |
| `allowedWorkspaceFolders` | one project folder |

**`desktopHome`: approved.** Setting it to `off` while Code remains on is the way to give users only Code.

**`codeModeWithSandboxEnabled`: incomplete.** Allowing Code Mode with the sandbox takes Claude Desktop 19.39161.0 or later, so verify the installed version. The team's SSH host also has Claude Code managed settings that require the sandbox. That file needs `sandbox.allowCodeMode` set to `true`, as does every other file or profile, on a device or an SSH host, that requires the sandbox.

**`allowedWorkspaceFolders`: conflicts with the goal.** Code Mode stays off under this key regardless of `codeModeWithSandboxEnabled`, and limits on built-in tools have the same effect. The profile can keep the folder limit or allow Code Mode, but it can't do both.

**`allowedEgressHosts`: doesn't cover scripts.** The list governs the hosts that shell commands reach. Code Mode scripts execute outside the sandbox, so when a web page or file misleads Claude, a script can use the user's full access and reach hosts beyond the two listed.

Once allowed, Code Mode remains off until each user enables it in their Claude Code `settings.json`.